**Q: Now that Okta SSO is configured for Claude, how do I actually give coworkers access, and when do their accounts show up?**

Use the **Assignments** tab of the Claude app in Okta to assign the people or Okta groups that should have access. When their accounts appear depends on your provisioning method. If SCIM is enabled, which is possible on Claude Enterprise plans and eligible Console organizations, Okta provisions the assigned people automatically. If you use just-in-time (JIT) provisioning, which is the route for Team plans, each person is provisioned the first time they log in through SSO. Under JIT, then, an assigned coworker isn't provisioned in Claude until that first login.